**Q: Which periods does the tax-prep skill in Anthropic's small-business plugin cover when it checks the books, and what comes out of that step?**

That is Step 1, "Books first," in which the skill runs `month-end-prep` over the periods the tax work depends on. The scope follows the mode. For `quarterly` mode, it is year-to-date (YTD) through the last completed quarter. For `1099` mode, it is the full tax year. Step 1 has three outputs: reconciled YTD net income, reconciled vendor and contractor payment detail, and a list of anything still unresolved. The reconciled figures are what Step 2, `tax-season-organizer`, then uses to prepare the tax materials.